**Q: How do I script workspace creation and encryption-key setup for Claude Models on Google Cloud (Anthropic managed)? I have an Admin API key ready.**

Do both tasks in the Claude Console instead. On Claude Models on Google Cloud (Anthropic managed), most Admin API endpoints are not offered, and Admin API keys (`sk-ant-admin...`) don't work at all. Workspaces are managed in the Console. CMEK keys, meaning customer-managed encryption keys, are registered, verified and attached there too.

What you can reach programmatically on this platform is reporting: the beta usage and cost analytics endpoints and the legacy usage report. Those calls go through the organization-level base URL and authenticate with Google Cloud credentials and `roles/claude.admin`.